"Model IDs and versioning" is the Claude Platform documentation page that explains how model IDs, aliases, and pinned snapshots work. Its address is https://platform.claude.com/docs/en/about-claude/models/model-ids-and-versions. A model ID is the string that identifies a model on a platform, such as `claude-mythos-5` for Claude Mythos 5 on the Claude API or `anthropic.claude-mythos-5` for that model on Amazon Bedrock.